A "—" in a cell of the digest's deal table means that a date is not available or that a pre-money or post-money valuation was not disclosed. The two date columns, Announced and Closed, can never be dropped, and they follow the `MMM DD` pattern. They sit among nine columns: Company, Type (Series X), Announced, Closed, Amount ($M), Pre-Money ($M), Post-Money ($M), Lead Investor and Deal Link. Covering the 4–6 most notable deals, this is the Top Deals table of S&P Global's funding-digest skill.